**Authenticating a request for effective organization settings**

A caller who wants to read the settings in force for an organization through Anthropic's Compliance API identifies itself with a Compliance API key. In curl, the key can be sent as a bearer token on `GET /v1/compliance/organizations/{organization_id}/settings`. Only organizations within that key's hierarchy can be read, and any other organization ID returns 404. The token goes in the `Authorization` header, written as this curl option:

```bash
-H "Authorization: Bearer $ANTHROPIC_COMPLIANCE_API_KEY"
```